**Q: Are Claude's scheduled tasks a Max or Enterprise perk? I'm on Pro.**

Pro is enough. Scheduled tasks, which have Claude run recurring work for you, come with every paid plan: Pro, Max, Ultra, Team, and Enterprise.

Two conditions apply only to the legacy interface, which you can recognize by a message box that shows **Chat** and **Cowork**. With that interface, scheduled tasks on web and mobile are in beta on Team plans. On Enterprise plans, an owner has to enable Cowork on web and mobile before people can use scheduled tasks there.